# Keeping enterprise client credentials on one authorization server

A client secret or private key used in the MCP Inspector's enterprise-managed authorization can be pinned so that only one resource authorization server ever receives it. Once pinned, a mismatched authorization server halts the flow early, ahead of the step that trades the enterprise IdP sign-in for an ID-JAG credential. Nothing gets minted, and the client credential is never transmitted. Pinning also overrides **Skip issuer metadata validation**, which has no effect on that MCP server in the meantime. Name the authorization server in **Resource AS Expected Issuer**, whose file key is `oauth.expectedIssuer`.